With the time-series graphics finished, a sell-side associate wants to know what else an earnings update must show and what can be dropped when pages run short. The earnings-analysis skill's workflow, in the earnings-reviewer plugin of Anthropic's financial-services repository, requires four more charts.

Revenue by segment/geography is a stacked bar or table comparing the current quarter year over year (YoY), with growth rates by segment. The beat/miss summary is a waterfall or table of what drove variance from estimates. The estimate revision chart is a bar chart of old versus new fiscal-year (FY) estimates. The valuation chart uses P/E or EV/EBITDA and shows the historical range, current multiple and fair value multiple.

Optional charts, if space allows, are a peer comparison (if peers have reported), guidance versus Street estimates, cash flow metrics, and balance sheet highlights if notable. Those four are the ones the associate can leave out.